**AI Fluency for pK–12 educators: an overview**

"AI Fluency for pK–12 educators" is a course on Claude Academy for teachers and staff who work in pK–12 education. Its purpose is practical: participants build skills for collaborating with AI so that they can support student learning while staying true to their mission and values. The course takes a human-centered approach and shows how its ideas apply to common tasks in education.

The organizing idea is the 4D Framework of AI Fluency, a set of four interconnected competencies: Delegation, Description, Discernment and Diligence. The course presents these four as the grounding for every productive AI collaboration an educator undertakes. A participant who finishes should be able to define AI Fluency and explain how the framework applies to their own teaching practice.

Two organizations made the course together. Anthropic, the frontier AI safety company that makes Claude, partnered with Teach For America, a leadership development organization. Their work drew on research with pK–12 educators about what those educators actually need from AI adoption, what concerns them about it and what they hope it can do.

The curriculum builds on an earlier Anthropic course, "AI Fluency: Framework & Foundations", and adapts it for the pK–12 setting. Three features of that setting motivate the adaptation: resources are limited, educators are accountable to multiple stakeholders, and the work is mission-driven. Together these conditions create unique considerations for collaborating with AI.